# Cookbook: building Managed Agents objects without a `type` in Java, PHP and Ruby

These recipes apply to the Claude API SDKs for API version `2026-10-21` (Java v3, Ruby v2 and the matching PHP release). Required fields with one possible value are now constants that the SDK classes fill in. The classes below belong to the beta Managed Agents namespaces.

## A text block

```java
BetaManagedAgentsTextBlock.of("Hello Claude!");
```

```php
ManagedAgentsTextBlock::with(text: 'Hello Claude!');
```

```ruby
Anthropic::Beta::Sessions::BetaManagedAgentsTextBlock.new(text: "Hello Claude!")
```

Java adds that `of` factory to any class left with one required field. The builder remains available as `BetaManagedAgentsTextBlock.builder().text("Hello Claude!").build()`, minus the old `.type(BetaManagedAgentsTextBlock.Type.TEXT)` call. PHP's `with()` refuses `type:` with "Unknown named parameter", and positional arguments that came after it shift up by one. Ruby treats `type:` as a keyword with a default.

## An object with no required fields in Java

```java
BetaManagedAgentsAlwaysAllowPolicy.builder().build();
```

Such classes no longer have `of(type)`, and their unions drop the enum overloads like `ofAlwaysAllow(type)`.

## Adding a session resource

In PHP, the `type` argument of `$client->beta->sessions->resources->add()` defaults to `'file'`, so omit it. If you do pass it, or call `withType()`, only the string is accepted. Ruby's `client.beta.sessions.resources.add` likewise lets you leave out its `type:` keyword.

## Requests written as plain data

The default lives in the SDK classes. PHP arrays and Ruby hashes are unchanged and must still carry their type:

```ruby
client.beta.sessions.events.send_(
  session.id,
  events: [{type: "user.message", content: [{type: "text", text: "Hello Claude!"}]}]
)
```